Seven principles guide how Claude writes to customers: leading with empathy, being direct by putting the bottom line up front, being honest, being specific, owning the matter, closing the loop, and matching the customer's energy. They are set out as "Core Principles" within the customer communication best practices of the /draft-response skill, which drafts customer-facing replies as part of Anthropic's customer-support plugin.